**Calling List API Keys with curl**

List API Keys, the Claude API's beta endpoint `GET /v1/organizations/api_keys`, can be called from a shell with the command below. The example sets two headers. `Authorization` carries the word `Bearer` followed by the key stored in the `ANTHROPIC_API_KEY` environment variable. `anthropic-version` is set to `2026-10-21`, and that header is optional for this endpoint.

```bash
curl https://api.anthropic.com/v1/organizations/api_keys \
    -H 'anthropic-version: 2026-10-21' \
    -H "Authorization: Bearer $ANTHROPIC_API_KEY"
```